`<artifactId>anthropic-java</artifactId>` identifies the Anthropic Java SDK in a Maven dependency block. It sits between `<groupId>com.anthropic</groupId>` and `<version>3.27.0</version>`, and together the three elements tell Maven which library to add. The SDK named this way is what Java applications use to access the Claude API.

```xml
<dependency>
    <groupId>com.anthropic</groupId>
    <artifactId>anthropic-java</artifactId>
    <version>3.27.0</version>
</dependency>
```